# Worked example: finishing an intake with `/matter-intake`

This example follows the last steps of the `/matter-intake` skill in the litigation-legal plugin (anthropics/claude-for-legal), using the skill's own illustrative matter name, "Acme v. Us 2026".

**Key dates.** Claude asks counsel for the response deadline, which may be an answer, an objection or an opposition. It then asks for the next hearing or conference, the statute of limitations cutoff if one applies to the matter, and any regulatory deadlines.

**Initial posture.** The final step of the intake produces a theory one paragraph long. It answers three questions: "What's our story?", "What's theirs?" and "What's the pivot fact?" Counsel then picks an initial posture from `fight | settle | investigate | wait`.

**Slug.** The matter needs a short identifier for its folder. The rule is lowercase letters, hyphens between words and the year last, so "Acme v. Us 2026" becomes `acme-v-us-2026`. Before writing, Claude checks `_log.yaml`, the log of matters, to confirm that no other matter uses that slug.

**History file.** The file `matters/acme-v-us-2026/history.md` is seeded from this template, with the intake as entry zero:

```markdown
# History: [Matter Name]

Append-only event log. Most recent at top.

---

## [YYYY-MM-DD] — Matter opened

[Source, who brought it in, initial triage summary, outside counsel assigned, legal hold issued yes/no.]
```

Because the log is append-only and ordered with the newest entry at the top, later events go above this "Matter opened" entry rather than replacing it.